Not every Model Context Protocol (MCP) setup has to connect the client and server through standard input/output. Since MCP is transport agnostic, meaning the two sides can communicate over different protocols, a developer can link the MCP client and the tool-providing MCP server with a network protocol instead. The options include HTTP, WebSockets and various other network protocols.